Gap-surfacer, a skill in the regulatory-legal plugin of Anthropic's claude-for-legal repository, follows policy gaps from discovery to closure. A gap is a place where a company policy may not meet what a regulation requires. The skill takes in the gaps found by the policy-diff skill, records each open gap with its remediation status, shows which ones are open and aging, and routes them to their owners. It also notifies those owners through Slack, asking the user to confirm each message before it goes out.